# Worked Example: The PROTAC Story and Comparable Goal Substitution

Comparable Goal Substitution is Strategy 2 of the Problem Inversion Strategies reference in the scientific-problem-selection skill of Anthropic's Bio-Research plugin. It applies to existential threats to a project, where the original goal is out of reach, and it aims at a different goal of equal value. The reference labels "I failed to do X" the wrong mindset and "The world needs Y instead, which I CAN do" the right one.

**The case.** In the PROTAC story, drawn from lectures, goal A was to degrade a specific therapeutic target, and it failed. Goal B, which was achieved, was to map which kinases are degradable. The reference judges B more impactful because it delivered a general principle along with method validation. It also produced what the reference calls an important discovery: target engagement does not equal degradation.

**The six-step framework for your own project.**

1. State the original goal. In the PROTAC story, this was degrading the specific target.
2. Give the specific reason it failed.
3. List what you can do with current data and tools.
4. Generate comparable goals, with three options. Mapping degradable kinases was the substitute goal in the story.
5. Analyze which option is most valuable.
6. Decide how to frame it, as a communication strategy.

**Testing the options.** Phase 4 of the reference's four-phase workflow supplies five criteria for every alternative generated. Scientific value asks how interesting the alternative is, feasibility how hard it is to execute, and timeline how long it will take. Impact compares it with the original plan, and the last criterion asks whether you still have an advantage.